Newly founded and short of time, Kofi's consulting UG has a questionnaire from the tax side to complete. He also wants to send the tax office a message and see which tax processes exist for his company.

The Legistry connector for Claude, listed in the Claude marketplace for German GmbH and UG companies, names three tax capabilities. Claude can fill out the Fragebogen zur steuerlichen Erfassung, the tax registration questionnaire. It can view ELSTER processes (ELSTER-Vorgänge). And it can prepare messages to the Finanzamt, the tax office. The tool list includes `create_steuerliche_erfassung`, whose name matches the questionnaire.

The verbs in the listing are specific: the questionnaire is filled out, ELSTER processes are viewed, and messages are prepared. With his company in a Legistry account, Kofi can ask for each of these. According to the listing, Claude asks his permission before any change.